A market researcher has dozens of customer interviews transcribed and needs to find every mention of delivery delays, fix a misspelled brand name, and sort the files by client. He wants to know whether Claude has tools for this once the Scriptivox plugin is added. The plugin's listed tools cover both working on transcripts and organizing them. For transcripts and subtitles, they include get_transcript, edit_transcript, export_transcript, find_in_transcripts and edit_subtitles. For organizing, they include open_library, list_folders, move_to_folder, list_workspaces, move_to_workspace and list_tags. By their names, find_in_transcripts fits his search, edit_transcript fits the spelling fix, and move_to_folder or move_to_workspace fits the sorting.